Different parts of one application often have different needs, and matching a model to each part helps a team manage total cost and performance. Many teams therefore mix Claude model families. Complex tasks that need deeper reasoning go to Claude Opus, the main business logic runs on Claude Sonnet, and the interactions that users see, where speed is crucial, are handled by Claude Haiku.